# Choices That Stick When a Company Sets Up EFS for Its Customers

On Claude Platform, a company prepares its organization to offer Enterprise Frontier Safeguards (EFS) to customers a single time. The work has three parts: accepting the terms, connecting a storage bucket, and creating the workspaces that carry customer traffic. Several settings along the way are permanent, which is why the sequence is fixed. Amazon Bedrock has a separate procedure for offering EFS, and nothing here replaces it.

Three hard-to-reverse or irreversible choices come up in the Verification Portal (portal.anthropic.com), around the time the terms are accepted.

| Choice | What it locks in | What to settle first |
| --- | --- | --- |
| **Customer use** | The company cannot switch back on its own. | Read the **Enterprise Frontier Safeguards** card under **Programs**. If it does not mention customers, pick **Customer use** when the portal asks, before accepting. |
| Internal organization link | The link cannot be undone. | The card's setup steps can create or link the organization for the company's internal use, so know which one is meant. |
| PHI confirmation | HIPAA readiness is ruled out for that organization. | Find out whether customer traffic includes protected health information (PHI). |

Two of these rows have a consequence beyond the table. When the card is silent about customers and the portal never offers **Customer use**, the admin stops and asks the Anthropic account team. As for PHI, an organization that processes it does not get EFS at all, so a company whose customers send PHI plans how to split that traffic off before it accepts the terms.